Beatriz set `isLocalDevMcpEnabled` to `false` for her agency's Claude Desktop devices and considered local MCP servers settled. After an update, a developer shows her a local server running in a Code session. It belongs to a plugin that the agency installs for everyone.

This is the behavior that v20.24353.0 (2027-01-05) introduced for third-party (3P) deployments. Even when `isLocalDevMcpEnabled` is `false`, local MCP servers of plugins that the organization requires or installs for all users start in Code sessions.

To keep them off, Beatriz also sets `allowedPluginMcpServers`. That setting reaches further than local servers, because it limits remote servers in Code sessions too. She should consider which remote servers her developers depend on before she sets it.